The xTiles plugin for Claude includes six tools that create content from Markdown. One makes a project, one makes a view, and four make tiles. The Claude marketplace listing names them as follows:

```
xtiles_create_project_from_markdown
xtiles_create_view_from_markdown
xtiles_create_tiles_from_markdown_by_view
xtiles_create_tiles_from_markdown_in_view
xtiles_create_tiles_from_markdown_in_my_planner
xtiles_create_tiles_from_markdown_in_project_planner
```

All six names contain `from_markdown`. They account for six of the 24 tools that the xTiles plugin lists.